Mount descriptions are short notes that Claude Managed Agents injects into the system prompt, one for every memory store attached to a session. A memory store (public beta) is a persistent collection of small text documents that appears as a directory in the session container. Each note lists the store's name, its path, the `instructions` given when it was attached, and its access mode. The injection is automatic, so the agent learns that the store exists without the developer mentioning it.